To resend streamed reasoning later, an application needs the encrypted full thinking attached to each block, and the Claude API sends it separately from the text. Text pieces arrive in `content_block_delta` events shaped like `{"type":"thinking_delta","thinking":"..."}`. One more delta follows before `content_block_stop`:

```json
{"type":"signature_delta","signature":"EqQBCgIYAhIM1gbcDa9GJwZA2b..."}
```

Letting the SDK's final-message helper assemble the result ensures that no thinking block loses the value from this `signature_delta`.